**Q: In a hand-written Claude Desktop on 3P config for Claude Models on Google Cloud (Anthropic managed), I expected four values for `inferenceCredentialKind`, one per auth method. What's the value for a credentials file?**

There are only three values, because two methods share one. A credentials file uses `vendor-profile`, and so does gcloud sign-in. In-app Google sign-in uses `interactive`, and a helper script uses `helper-script`.

What separates the two `vendor-profile` cases is the path: for a credentials file you also set `inferenceVertexCredentialsFile` to the file's absolute path, while gcloud sign-in has no credentials file path, so the app uses the user's Application Default Credentials.